Nikhil has wrapped every Claude call in his insurance-quoting service with the same hand-written Java boilerplate so that shared logic runs around each request. The wrapper is duplicated in nine classes, and he wants the client itself to offer a place to hook in.

Interceptors are the feature to reach for. The Anthropic Java SDK added interceptors support to its client in version 2.36.0, released on 2026-06-04. Nikhil's service is on 2.35.0, one release too early, so he should upgrade to 2.36.0 or later before refactoring.

The SDK went on to use interceptors for its own features. Version 2.43.0 (2026-06-18) mentioned a refusal-fallback interceptor, and version 3.27.0 (2026-12-22) added `BetaAutoResumeInterceptor`, which resumes a turn that stops early.